Lucía maintains an in-house LLM gateway and is puzzled by a report from a data scientist on Claude Desktop on third-party (3P). His long session couldn't summarize itself to free up space, and the error was `API returned an empty or malformed response`. Yet the request she finds has a success status.

That combination fits how compaction, the summarizing step, is retried. After certain streaming failures, such as a stream that stops partway, Claude Code sends the summary request again with the `stream` field set to `false`. The message means that this non-streaming request got a success status but a body that wasn't a Messages API response. The body could be empty, an HTML page, a stream of server-sent events, or JSON in another format. Lucía therefore inspects what her gateway returned in the body of that request.